**Q: Our team keeps emailing around new zip files of our Claude Code plugin every time I change something, and it's getting silly. Is there a setup where people just get my updates?**

Yes: list the plugin in your own marketplace. Each teammate adds your marketplace to Claude Code once, installs the plugin by its name, and receives the updates you make. That replaces the routine of passing around directories or `.zip` files, which is a method suited to sending a plugin to a few people.

Check the optional `version` field in the plugin's manifest, `.claude-plugin/plugin.json`, before you release. Setting `version` keeps users on that version until you change the value, so a plugin marked `"version": "1.0.0"` stays at that release for your teammates until you edit the field.